**Troubleshooting Linked billing setup and approval**

These entries cover Claude Platform Linked billing, a beta feature on the Claude API in which a customer's Claude organization pays for requests that name their user profile, a record in your organization.

**Several profiles exist for one customer.** Repeated create requests are the cause. Reusing a `reference_id`, your own ID for the customer, doesn't return the earlier profile; each request makes another. Create the profile once and store its ID with the customer's record.

**A profile can't be billed.** Check whether Anthropic has limited your organization to billing customers. In that case the profile needs `"access_type": "passthrough"`. Send it at creation, or update `access_type` on a profile you already have.

**The customer can't find their organization on the approval page.** The page lists only the organizations of the Claude account that is signed in, so confirm which account the person is using. The choice matters, since the selected organization pays.

**The approver is asked for a spend cap.** This is expected until your app is live. During that period, the person approving must set a spend cap for the app.

**An approval link no longer works.** The redirect to `https://auth.claude.com/oauth/authorize` carries `client_id` and `request_uri`, and the `request_uri` works once and lasts 10 minutes. Obtain a new one by sending another pushed authorization request, the back-end call to `auth.claude.com`, for each click.